# Questions and answers: measuring Claude Tag spend

**What is Claude Tag, and where is its cost reported?**
Claude Tag is Claude in Slack. Its cost appears in the Claude API's Get Cost By Dimension endpoint, `GET /v1/organizations/analytics/cost`, which accepts an API key with the `read:analytics` scope or an Admin API key.

**Does the request need a special header?**
Yes. Because the endpoint is in beta, `anthropic-beta` must contain `analytics-usage-cost-2026-08-24` on every request. You may leave out `anthropic-version`, which is optional here. A request looks like this, with authentication omitted:

```http
GET /v1/organizations/analytics/cost?starting_at=2026-09-01T00:00:00Z&products[]=claude_tag&group_by[]=claude_tag_category
anthropic-beta: analytics-usage-cost-2026-08-24
```

**How can I separate what people asked for from what Claude did unprompted?**
Read `group.claude_tag_category`, which is populated only when `claude_tag_category` is in `group_by[]`. Spend labeled `engaged` comes from a person addressing Claude in a channel or thread, and `dm` covers direct messages with Claude. The label `proactive` means that Claude responded without being addressed, `scheduled` means that a scheduled routine ran, and `monitoring` means that Claude was watching a channel it was asked to monitor.

**Can my code treat those five values as a closed list?**
It should not, since new categories may be added over time. It should also handle null, which marks usage that is not Claude Tag.

**A row shows an `amount` of `"4800"`. Is that $4,800?**
No, it is $48. Both `cost.amount` and `cost.list_amount` are strings in fractional cents. The first is the amount after discounts but before credits, and the second is the list price before discounts. `cost.currency` is currently always `"USD"`.